# Review comments: preparing a plugin repository for claude.ai organization sync

A developer at a company on a Team plan opened a pull request titled "Ready to add in claude.ai organization settings." The plugin already works in Claude Code. The repository has a `.claude-plugin/marketplace.json` that lists the plugin, and the plugin's folder has a `bin/` directory at its top level.

**Blocking: the `bin/` directory.** Organization sync, which reads the repository into claude.ai organization settings, rejects any plugin with a top-level `bin/` directory. This must change before anyone adds the repository.

**Blocking: "it works in Claude Code" isn't enough evidence.** Claude Code is more permissive than organization sync on two points: the visibility of the repository and the plugin source types it accepts. Compare the repository and its plugin sources with the organization sync rules before merging.

**No change needed: the proposed "chat-only" fork.** A second folder is unnecessary. Chat, Cowork and Claude Code can all use the same plugin folder, because a surface ignores components it doesn't load.

**Please revise: the announcement draft.** It tells chat users they will get every behavior that developers get. Go through the components one at a time against plugin feature support across platforms, and promise chat-only colleagues only what chat loads.

**Answering your question about visibility.** Adding the plugin through organization settings does not list it publicly. It stays private to the organization. A public listing would require publishing it to the directory, which is a separate process.